**Q: My MCP client already declares the `refresh_token` grant type, but one authorization server never sends a refresh token. Is there something else it might be waiting for?**

It may be waiting for the `offline_access` scope. Some Authorization Servers issue refresh tokens only when `offline_access` is explicitly requested, and that group includes both fully OpenID Connect (OIDC) compliant servers and servers that merely adopted the convention. SEP-2207, the Model Context Protocol (MCP) proposal created 2026-02-04 and now Final, allows `offline_access` as an alternative signal so that such deployments have a compatible path. Your client MAY add the scope when the Authorization Server's metadata lists it in `scopes_supported`. It MUST NOT treat the request as a guarantee, because the server keeps discretion under its own policies. Later changes appear in the current MCP specification.